Reading an organization's Security posture results through the Compliance API leaves a trace. Whether the caller uses a parent organization key or a single-organization key on Claude Enterprise, a call to `GET /v1/compliance/organizations/{organization_id}/security_posture` produces exactly one activity, provided that it has no query parameter and clears the key, scope, and version checks. That activity is named `compliance_api_accessed`.